**Worked example: building and stress-testing a buyout model in Claude for Excel**

Claude for Excel is an Excel add-in, generally available on Pro, Max, Team, and Enterprise plans, that works on the workbook you have open. This example follows an analyst who starts from a leveraged buyout (LBO) template.

*Filling the template.* The analyst types, "Populate this LBO template with a $500M purchase price and 6x leverage." The add-in can fill in a template that already exists, and it can also generate a new model from a natural language description. With only a trial balance on hand, the analyst could have asked, "Build a three-statement model from this trial balance."

*Answering a warning.* Some of the template's cells still hold figures from an earlier deal. Claude for Excel has overwrite protection, so it warns the analyst before replacing existing data. The warning exists to prevent accidental data loss, and the analyst reads it before going ahead.

*Changing an assumption.* Next comes "Change the discount rate to 8% and update dependent calculations." The add-in updates cell values without breaking the relationships between formulas, so the downstream cells recompute correctly from the new rate.

*Chasing an error.* The summary tab shows a #REF! error. The analyst asks, "Find the source of the #REF! error in the summary tab." Claude for Excel can locate the root cause of a calculation error and suggest a fix.

Before sending anything out, the analyst checks the model by hand, because Claude for Excel is not recommended for final client deliverables without human review or for audit-critical calculations without verification.